The Symptoms section of `test-failures.md`, a fictional worked-example triage reference in Anthropic's On-Call Kit, lists four signs of a CI test problem. The first is tests failing across unrelated PRs instead of on just one branch. The second is tests that should run silently not running, a coverage gap the file calls "the quiet one". The third is a single test flaking at an elevated rate. The fourth is CI that is green locally but red in the pipeline, or vice versa.